`<!-- claude-pr-steward-disable -->` is a marker that, when it appears in a GitHub pull request's description, keeps Claude Code's PR Steward from starting on that pull request. To get PR Steward going, first remove the marker from the description, and then post this comment on the pull request:

```
@claude steward
```